**`context.callAgent<T>(options)` in the email-agent demo**

`callAgent` is a method of the context object given to listener handlers in the Claude Agent SDK email-agent demo (TypeScript). It sends Claude a prompt and returns a structured response, which lets a listener use AI for complex analysis. The options hold the `prompt`, a JSON Schema in `schema`, and a `model` of `"haiku"`, `"sonnet"` or `"opus"`.

```typescript
const result = await context.callAgent<ResultType>({
  prompt: "Your prompt here with email content",
  schema: {
    type: "object",
    properties: {
      field: { type: "string" }
    },
    required: ["field"]
  },
  model: "haiku" // or "sonnet" or "opus"
});
```